Typed tool inputs and typed replies share one setup in the Anthropic Rust SDK (beta) for the Claude API. The project adds three crates, `anthropic`, `schemars` and `serde`, with two features switched on:

```bash
cargo add anthropic schemars serde --features anthropic/schemars,serde/derive
```

A struct such as `GetWeather`, passed to `Tool::for_type::<GetWeather>("get_weather")`, or `Order`, passed to `parse::<Order>(params)`, is then marked with the same line: `#[derive(serde::Deserialize, schemars::JsonSchema)]`.